An MCP server that works with local files needs two things: permission to use certain files and folders on the user's machine, and a way for Claude to know where those files are. The Model Context Protocol (MCP) covers both needs with a feature called roots. Granting a folder as a root marks it as accessible to the server and points Claude to a place to search. Keeping the server inside those folders is up to the developer's own code, since the MCP SDK leaves enforcement to the server.